**claude.ai sync** in Claude Code loads the skills enabled in your Claude settings into the terminal. It covers skills you created, skills you turned on, and skills an owner provisioned for your organization. Two conditions apply: Claude Code must be v2.1.273 or later, and you must sign in with the same Claude account. No syncing takes place when Claude Code is signed in with an API key or runs on a cloud provider such as Amazon Bedrock.